A founder who handles sales for his own startup notices that some companies in Common Room come with a long record of past activity, while others are businesses his team has never dealt with. He asks where each kind of record comes from.

The Prospector usage guide in the Common Room plugin, found in the anthropics/knowledge-work-plugins repository on GitHub, gives each object type its own origin. A `ProspectorCompany` record is a net-new company, and it is drawn from Common Room's external data graph. An `Organization` record is an account already in Common Room. It comes from the Common Room workspace and carries a full profile together with signal history. The companies with a long record of activity are therefore `Organization` records, and the unfamiliar ones pulled from outside his workspace are `ProspectorCompany` records.